**I keep piling everything into CLAUDE.md, figuring more instructions means better behavior. Is that how Claude Code should be configured?**

Aim for a lean file. CLAUDE.md is where you write instructions for Claude Code, and the goal is a short one that Claude actually follows. Procedures you repeat have their own home: package them as skills. A third part of configuration is the permission mode, which you should pick to suit each job. Rules that are non-negotiable are enforced with hooks. Claude Academy's course Claude Code in Action covers these choices together under the topic of configuring Claude.